**A usage type with almost no `null` values**

Most fields of `Usage`, which carries token statistics in the Claude Agent SDK for TypeScript, may be `null`. One variant makes all of them non-nullable apart from `fallback_credit`. That field is special in a second way too: `@anthropic-ai/sdk` added it in 0.115.0, so whether it exists on `Usage` comes down to the version installed. The variant is called `NonNullableUsage`.

```typescript
function cacheReads(usage: NonNullableUsage): number {
  return usage.cache_read_input_tokens; // typed as number, not null
}
```